An astronomy club's data tool has a Claude assistant that must install plotting libraries and reach the club's own tool server. The Go developer wants restricted connectivity that still leaves those two doors open.

Limited networking on a Claude Managed Agents cloud environment fits. In the Anthropic Go SDK, the `Networking` field of `anthropic.BetaCloudConfigParams` has the type `anthropic.BetaCloudConfigParamsNetworkingUnion`, and its `OfLimited` variant selects limited networking. That variant takes an `anthropic.BetaLimitedNetworkParams` with two boolean fields: `AllowPackageManagers` allows package managers, and `AllowMCPServers` allows MCP (Model Context Protocol) servers. Each is switched on with `anthropic.Bool(true)`.

```go
OfCloud: &anthropic.BetaCloudConfigParams{
    Networking: anthropic.BetaCloudConfigParamsNetworkingUnion{
        OfLimited: &anthropic.BetaLimitedNetworkParams{
            AllowPackageManagers: anthropic.Bool(true),
            AllowMCPServers:      anthropic.Bool(true),
        },
    },
},
```

This block goes inside `anthropic.BetaEnvironmentNewParamsConfigUnion`, the `Config` value passed to `client.Beta.Environments.New`. The first flag covers the plotting libraries, and the second covers the club's server, which is an MCP server.